Ending one dynamic workflow run (beta) on a self-hosted Claude Managed Agents server requires its session ID and run ID, so the first step is to list the open runs. A Kubernetes deployment whose server values file has `earlierNames: true` needs the earlier object names in place of those shown below. The listing comes from executing `cma-server sched` with `runs` inside the deployment:

```bash
kubectl -n cma-server exec deployment/cma-server -- /usr/local/bin/cma-server sched -config /etc/cma-server/config.yaml runs
```